**Giving a pod a SPIFFE ID for Claude API access**

A pod runs in the `inference` namespace under the Kubernetes service account `worker`, and it needs a SPIFFE identity to federate with the Claude API. Those two attributes are the usual selectors for a pod in SPIRE. After looking up the node's UID with `kubectl` and substituting it for `NODE_UID`, the pod is registered with `spire-server entry create`:

```bash
# NODE_UID comes from:
#   kubectl get node <node-name> -o jsonpath='{.metadata.uid}'
spire-server entry create \
  -spiffeID spiffe://prod.example.com/ns/inference/sa/worker \
  -parentID spiffe://prod.example.com/spire/agent/k8s_psat/prod-cluster/NODE_UID \
  -selector k8s:ns:inference \
  -selector k8s:sa:worker
```